**Need a cheat sheet: Claude Opus 5.5 effort levels, cost versus coding score?**

Effort is the setting that trades cost for intelligence on a request. Anthropic measured Claude Opus 5.5 on its subset of the SWE-bench Pro coding benchmark in September 2026, with `high` as the reference point:

- `low`: roughly a third of the cost per task, about 8 points lower.
- `medium`, the default for Claude Opus 5.5: about 70% of the cost, about 2.5 points lower.
- `xhigh`: 2.5 times the cost, about 1.4 points higher.

These ratios were computed from unrounded costs, so dividing rounded dollar figures may not reproduce them exactly. The `xhigh` line rests on one run, while the other settings average two. Use the numbers as a guide and test your own workload.